A build script for a mobile banking app asks Claude to turn commit messages into release notes. Its author pulls the answer out of the response with a `grep` pattern followed by `sed`. That worked until one set of notes contained a quoted button label and several lines, and the script published half a sentence.

Shell scripts should parse Claude API JSON responses with `jq`, a command-line JSON processor, and not with `grep` or `sed`. A JSON string can contain any character, so regex parsing breaks on quotes, escapes or multi-line content. The fix captures the Messages API response and hands it to `jq`:

```bash
response=$(curl -s https://api.anthropic.com/v1/messages \
  -H "Content-Type: application/json" \
  -H "x-api-key: $ANTHROPIC_API_KEY" \
  -H "anthropic-version: 2026-10-21" \
  -d '{"model":"claude-opus-5-6","max_tokens":16000,"messages":[{"role":"user","content":"Write release notes for: fix login button label"}]}')

echo "$response" | jq -r '.content[] | select(.type == "text") | .text'
```